"Environment complete and functional" is the check that a Claude API eval supplies everything its tasks depend on: dependencies, fixtures and services that can be reached. A case that fails for every variant because a package is absent says nothing about those variants, since it measures the environment. Obstacles built into a task deliberately are a separate matter and should be told apart from such gaps.